A news-aggregation app sends two kinds of traffic to Claude: quick headline tagging and long-form briefings, each on a different model. The developer wants only the briefings' safety data written to the company's own storage and is looking for a per-model switch.

No such switch exists within a workspace. On Claude Platform, Enterprise Frontier Safeguards (EFS), the beta Zero Data Retention (ZDR) offering that writes Sealed Safety Data to customer-owned storage, covers every request to every model in a workspace where it is enabled. Models that don't require data retention are included, so the tagging traffic would fall under EFS too.

The split has to happen at the workspace level. The developer enables EFS in one workspace for briefings and keeps a separate workspace for tagging. The app then chooses the workspace by API key or by workspace ID.